# Troubleshooting: A Claude Prompt Worked in Testing but Breaks in Production

**Symptom.** An application built on Claude returned good results during development. After launch, real users submit inputs that the prompt handles badly.

**First check: how was the prompt tested?**

- *It was run once and accepted.* A single test leaves a significant risk of exactly this failure, because unexpected user inputs were never exercised.
- *It was run a few times and adjusted for a corner case or two.* This beats a single run, but the fixes address only the situations that the developer thought of. The application remains exposed to everything else that users try.

**Underlying cause.** Both habits are common traps among engineers, even on serious applications. People naturally test with the inputs that seem obvious to them. Real users interact with a prompt in ways its author never anticipated, so a small hand-picked set of tests gives a misleading picture of reliability.

**A fix that falls short.** Patching the prompt for the one reported input and trying it a few more times repeats the second habit. The next unanticipated input can still break it.

**Recommended fix.** Move to systematic evaluation. Run the prompt through an evaluation pipeline, meaning automated testing that scores it. The pipeline returns objective scores that show how the prompt performs across a wide range of scenarios. Use those scores to guide each revision.

**Prevention.** Put future prompt changes through the pipeline before release. Scores across many scenarios let the team iterate with confidence and catch issues before they reach production.